Scanning a week of failure logs from a property management portal, a developer notices that the same unfamiliar name ends the list of accepted permissions, whether the call was for activity events, groups or chats.

That name is `read:org_audit`, a read-only audit scope that covers every Compliance API read endpoint. A scope is a permission carried by a key, and a read endpoint's 403 `permission_error` message lists the scopes that it accepts after `Needed one of:`. Because `read:org_audit` satisfies any read endpoint, it appears there next to the endpoint's specific scope:

```text
Needed one of: ['read:compliance_activities', 'read:org_audit']
Needed one of: ['read:compliance_org_data', 'read:org_audit']
Needed one of: ['read:compliance_user_data', 'read:org_audit']
```

Either entry in a list is enough, and the key does not need both. Delete endpoints work differently: their 403 message uses `Needed:` and names the scope that they require.